A family cookbook looks cohesive when every recipe shares a layout, typography and color palette, even if the originals came in mismatched formats. To get there, a user uploads the recipes to Claude together, asks for the same template, typography and color scheme across all of them, and can request a table of contents page too. Product sheets, team profiles and other sets that need to look uniform can be processed by Claude in a batch the same way.